**No second approval after reconnecting**

Among the calls left to answer after a reconnect, some custom tool calls may look as if they still need approval when they don't. This happens in Claude Managed Agents sessions with async tools (beta). If your client allowed the call before the connection dropped, the next step is to run the tool and send back a custom tool result, without confirming again. The misleading signal is `evaluated_permission`, which keeps the value `ask` after the call has been allowed.